Anti-SLAPP statutes in many states alter the burden early in a case, some states make a retraction demand a precondition, and the line between per se and per quod claims is drawn differently from one jurisdiction to another. Counsel charting a libel or slander count meet these three warnings beneath a baseline element list that does not replace controlling local law. They come from the defamation template of the claim-chart skill in Anthropic's litigation-legal plugin.